`current.EvaluatedPermission`, where `current` is the event returned by `stream.Current()`, tells a Go client of Claude Managed Agents (beta namespace of the Anthropic Go SDK) when it owes the session an answer. If the field equals `anthropic.BetaManagedAgentsAgentEvaluatedPermissionAsk`, a tool call has paused for the client's decision. The client sends an `OfUserToolConfirmation` event to the same `session.ID` and carries on with the loop.

```go
if current.EvaluatedPermission == anthropic.BetaManagedAgentsAgentEvaluatedPermissionAsk {
    if _, err := client.Beta.Sessions.Events.Send(ctx, session.ID, anthropic.BetaSessionEventSendParams{
        Events: []anthropic.BetaManagedAgentsEventParamsUnion{{
            OfUserToolConfirmation: &anthropic.BetaManagedAgentsUserToolConfirmationEventParams{
                ToolUseID: current.ID,
                Result:    anthropic.BetaManagedAgentsUserToolConfirmationEventParamsResultDeny,
            },
        }},
    }); err != nil {
        panic(err)
    }
}
```